**Questions administrators ask about exceptions in Claude Desktop on 3P**

The three main keys here belong to the managed configuration of Claude Desktop in third-party (3P) deployments and date from version 1.2581.0.

*What does `disableNonessentialTelemetry` stop besides analytics?*
This boolean ("Block nonessential telemetry", default `false`) blocks product-usage analytics, which hold no message content, from the app and from Claude Code. Claude Code's error reports and other nonessential requests to Anthropic stop too, as do Claude Code's plugin auto-updates unless its settings allow them.

*Does it apply to every user at all times?*
No. It takes effect only in third-party mode, which a user can leave by picking Claude.ai at sign-in. Look to `deploymentMode` to prevent that.

*With `disableNonessentialServices` on, why is GitLab still being checked?*
That key ("Block nonessential services") stops the Code tab's pull request bar from adding or updating GitLab merge requests and Gerrit changes; GitHub pull requests remain visible. Claude Code may go on checking GitLab or Gerrit unless `disableNonessentialTelemetry` is also on.

*What keeps working under `disableNonessentialServices`?*
Artifacts render locally, minus online videos. Excel files in the Code tab still preview, but only through Claude's workspace (the local VM). Linux loses its spellcheck underlines, whereas Windows still downloads a dictionary for any language it cannot check natively.

*How is telemetry tagged when `deploymentOrganizationUuid` is unset?*
The app falls back to the organization of the Anthropic sign-in, if the connection has one. Failing that, the tag is a value derived from the connection settings or a placeholder UUID, and local data sits under that placeholder, which other unconfigured deployments share.